`copy-workspace-$SANDBOX` is a temporary Kubernetes pod for retrieving `/workspace` files in self-hosted Claude Managed Agents when `kubectl` finds no pod for the sandbox named in `$SANDBOX`. `jq` builds it from the sandbox's pod template, mounting the claim `workspace-$SANDBOX` read-only. Once it is Ready, you archive the files and delete it.

```bash
kubectl -n cma get sandbox "$SANDBOX" -o json | jq --arg volume "workspace-$SANDBOX" '{
  apiVersion: "v1", kind: "Pod", metadata: {name: ("copy-" + $volume)},
  spec: (.spec.podTemplate.spec | {
    runtimeClassName, nodeSelector, tolerations, imagePullSecrets, securityContext,
    automountServiceAccountToken: false, restartPolicy: "Never", terminationGracePeriodSeconds: 1,
    containers: [.containers[] | select(.name == "worker") | {
      name: "copy", image, resources, securityContext, command: ["sleep", "3600"],
      volumeMounts: [.volumeMounts[] | select(.mountPath == "/workspace") | .readOnly = true]}],
    volumes: [{name: "workspace", persistentVolumeClaim: {claimName: $volume, readOnly: true}}]})}' \
  | kubectl -n cma create -f - &&
  kubectl -n cma wait "pod/copy-workspace-$SANDBOX" --for=condition=Ready --timeout=5m &&
  kubectl -n cma exec "copy-workspace-$SANDBOX" -- tar -C /workspace -cf - . > "$SANDBOX.tar"
kubectl -n cma delete pod "copy-workspace-$SANDBOX"
```